`claude_plugin_deleted` appears on a Claude Enterprise organization's Compliance API Activity Feed when one plugin is deleted on its own, through the Plugins API or in claude.ai. It does not fire for every removal. Plugins dropped by a Git synchronization, by a marketplace deletion (which logs a single `marketplace_deleted`), or by deletion of a member's account or of the organization get no per-plugin event. The Plugins API itself announces no deletions and simply omits the plugin from the next list, so list the whole inventory again at intervals.